**Is `workspace_id` ever allowed next to an org-level credential in the Anthropic provider?**

As a rule, no. On the Claude API, a provider block that uses an organization-level credential, such as an `org:admin` login or an Admin API key, can't set `workspace_id`. The exception dates from provider 0.2.0. A regular API key that isn't scoped to a workspace can set it, and the key then acts in the workspace that `workspace_id` names. An Admin API key doesn't qualify.

Outside that case, `workspace_id` is optional and never chooses the workspace. The credential does, and the provider stops if the two differ. The provider is in beta, so expect breaking changes.